IAM permissions for Claude Models on Google Cloud (Anthropic managed) is a reference page that lists three things about the offering: its permissions, its roles, and its audit log types. The address is https://platform.claude.com/docs/en/api/claude-models-on-google-cloud-anthropic-managed-iam-permissions. The reference matters because this offering, the Claude API run by Anthropic and reached through a Google Cloud project, grants access through IAM roles on the project instead of API keys. For example, each identity that calls the API is granted `roles/claude.user`.